A computational biologist named Sofia has been asked to analyze expression results from several studies, and a neighboring team wants the same collection of data afterward. So far she has gathered records from Benchling by hand, one project at a time.

Her role is one the Benchling integration in Claude is intended for. Computational biologists and informatics teams use it to ask governance questions and to assemble curated datasets from Benchling, which can then support deeper analysis or be shared across teams. Through this remote connector Claude can search experimental results, study data, notebook content and structured records such as registry items, inventory and templates, within the permissions already set in Benchling. To use it, Sofia's organization must have Benchling AI (Deep Research) and remote MCP enabled in its tenant, plus V3 API access including the AI Agents endpoint.